The employment-legal plugin's cold-start-interview skill, in Anthropic's claude-for-legal repository, has a path for practices outside its standard categories. Its examples are international arbitration, public international law, amicus-only work, academic consulting, pro bono panels, tribal court, military justice and maritime. Claude invites such users to describe their practice in their own words, builds the profile from that free-form description, and flags which template fields were filled, which were adapted and which were left empty because they don't apply.